An RFC 8693 token-exchange service, or a standard OAuth2 protected resource that validates both the `aud` and `scp` claims, calls for an access token from the Claude Office add-in rather than its ID token. In that access token, `scp` is the scope that was granted and `aud` is the App ID URI of the API. The manifest setting that produces it is `entra_scope=api://<your-app-guid>/<scope>`, and `/.default` is accepted as well, asking for every consented scope.